**Q: Audit question: can I archive Claude's reasoning from a Managed Agents run by saving the thinking events?**

No, because those events hold no reasoning to save. During a Claude Managed Agents session, the `agent.thinking` event is a progress signal. It tells your client that work is under way, and it carries none of Claude's thinking text. An archive built from these events would record that progress was signaled, but it would not contain what Claude worked through.

The event is still useful for live status. A client can switch on a "working" indicator when `agent.thinking` arrives, so that a user watching the session knows it is active. Any feature that depends on reading or displaying the reasoning can't be built on this event.